**Limits of the unified Claude experience**

The unified Claude experience, where chat and Claude Cowork share one conversation, has five features that are missing or work differently:

- **Add from GitHub** isn't supported.
- **Branching** from an earlier point in a conversation isn't available.
- **Incognito chats** work, but Claude can't create files or run code in them.
- **Search** excludes older Cowork tasks.
- **Dispatch** has been retired.

The experience is offered on Pro, Max, and Ultra plans, and on Team and Enterprise plans where **Chat and Cowork unified** is turned on.